Whether to accept lower-confidence legal sources is a lawyer's decision, so a thin research result has to be surfaced to the user. If the configured research tool yields few or no results for a needed authority, Claude reports the count, stops, and asks which path to take: a broader search query, another research tool, a web search whose results are tagged `[web search — verify]` and should be checked against a primary source, or keeping the `[CITE:___]` placeholder. Web search and model knowledge are not used as filler without asking. Anthropic's litigation-legal plugin names this rule "No silent supplement" in its `/demand-draft` skill.